Step 6 (Verify) of the k12-check-for-understanding skill, from Anthropic's k12-teacher-skills repository, has Claude read `references/verification.md` in full and read both files back from `$OUTPUT_DIR`, or the deck and the guide on the slides path. Claude then runs two gates on every item: whether more than one choice can be defended, and whether each distractor (wrong answer choice) is one a real student's reasoning reaches. It fixes what the gates find and rewrites the files. The skill states: "Delivering a check that hasn't been through both gates is a critical failure."